**Handing an Opus conversation to another Claude model**

Whether earlier reasoning stays usable after you leave a Claude Opus model depends on the version that wrote it. From Claude Opus 5.5 or Claude Opus 5, seven destinations with preserved thinking read the thinking blocks: Claude Sonnet 5.6, Opus 5.5, Claude Opus 5.6, Claude Fable 5.1, Claude Mythos 5.1, Claude Fable 5.2, and Claude Mythos 5.2. Moving to Claude Haiku 5.5 or Claude Sonnet 5.5 leaves them unread. One Opus version has blocks that every other model with preserved thinking drops, and that is Opus 5.6.